**Triggers for a Claude Code cloud scheduled task**

Despite the name, a Claude Code cloud scheduled task (a saved prompt that runs on Anthropic's infrastructure, formerly called a routine) does not require a schedule. It can fire on a cron schedule, such as every morning at 9am; on an HTTP POST to its API endpoint, which lets your own code start it; or on a GitHub event, such as a new pull request landing. A recurring schedule runs at most hourly, so jobs that must repeat more often need a different tool. The feature is a research preview and its limits may change.